`builtinToolPolicy` in Claude Desktop accepts `ask` rules that include arguments, such as `Bash(curl *)` in Code or `Read(~/.ssh/**)`. Version 5.11492.0 (2026-11-12) changed these rules so that they showed the approval prompt on devices that have their own Claude Code managed settings. There was one exception: the change did not hold when those managed settings set `allowManagedPermissionRulesOnly`.